**What should my Safety Cases client do if `policy_categories` holds a value it has never seen?**

*So far I've only handled `cyber`, and anything else throws.*

Accept it and keep processing. Anthropic can extend Claude Platform's Safety Cases API, which is in beta and part of the Compliance API, in several places: new fields, new `policy_categories` values, new `enforcement_action` types, new close reasons in `status.reason.type`, and new kinds of Safety Notice (messages from Anthropic, classified by `kind.type`).

Replace the exception with a default branch for each of these, and configure your parser to tolerate extra fields. Throwing on an unknown value could stop your team from seeing a Safety Case that it has 7 calendar days to answer.